**`drop_block_probe.py` is first-party only**

`drop_block_probe.py` replays captured request bodies to find history edits that invalidate thinking blocks on preserved-thinking models such as Claude Sonnet 5.5. The Python script is first-party only: it talks to `/v1/messages` on the Claude API and cannot replay captures taken on Amazon Bedrock or Google Cloud Vertex AI. On those two platforms, run the account's own client and read the `input_transformations` array from its responses, where dropped thinking blocks are reported.